**API keys, `CLAUDE_CODE_OAUTH_TOKEN` and settings approval in Claude Code**

`CLAUDE_CODE_OAUTH_TOKEN` and API keys are examples of credentials for which Claude Code keeps a single approval of server-managed settings, stored with the cached copy of those settings in the configuration directory. Server-managed settings are the organization policy that Claude Code fetches from Anthropic's servers. The security approval dialog shows again when the settings that require approval change. It also shows again after `/logout` or `claude auth logout`, since each command deletes the cached copy.